Players of a mobile game chat with its characters, and any pause before a reply feels broken. The developer moved the dialogue from Claude Sonnet 5, with `thinking={"type": "disabled"}` in Python, to Claude Sonnet 5.6, where thinking can't be turned off and takes time.

For fast Messages API responses, she tries three options in order:

1. Use `low` effort, the setting that minimizes how much Claude Sonnet 5.6 thinks: `output_config={"effort": "low"}`.
2. If replies remain too slow, prompt the model to think less. This can lower quality, especially on tasks that need reasoning.
3. Only if neither is fast enough, use Claude Sonnet 5.5 (`claude-sonnet-5-5`) with thinking off.

The third option needs a different value from her old code: Claude Sonnet 5.5 turns thinking off with `thinking={"type": "between_tools"}` instead of `"disabled"`. A project already on Claude Sonnet 5.5 would stay there with thinking off at that step.